Two open items sit on the launch checklist at a fleet-telematics company: "Which agreement do we need with Anthropic?" and "Who clicks accept?" The company plans to let its customers ask Anthropic directly for no data retention.

Both are prerequisites on Claude Platform's path where end customers apply to Anthropic for zero data retention (ZDR). First, the organization that serves end customers needs a Legacy ZDR arrangement, since that arrangement is what provides ZDR. If the organization has none, the company asks its account team. Second, the company needs an admin who can accept the terms, so it should find out early who that is and how to open the Verification Portal. That admin later accepts the Platform Zero Data Retention terms there, after traffic has been separated into two workspaces.